Ocean Depths, a theme in the theme-factory skill of Anthropic's anthropics/skills GitHub repository, specifies two fonts in its typography. Headers are set in DejaVu Sans Bold, and body text is set in DejaVu Sans. The file `skills/theme-factory/themes/ocean-depths.md` gives these choices under its "Typography" heading, after the theme's palette of Deep Navy, Teal, Seafoam and Cream.